**Body parameters of Update a Vault**

The Claude API's Update a Vault endpoint, `POST /v1/vaults/{vault_id}` in the Managed Agents beta, accepts two body parameters: `display_name` and `metadata`. The first sets the vault's human-readable name, and the second patches its metadata. Both are optional. A vault is the object that stores credentials for agents to use in sessions. A body that supplies both parameters looks like this:

```json
{
  "display_name": "Example vault",
  "metadata": {
    "environment": "production"
  }
}
```